**Q: What is Gamma, and what did it get out of using Claude?**

Gamma is an AI-powered presentation platform and an Anthropic customer. It went viral after launching in March 2023, and as it scaled, the team became concerned about both quality and costs. According to Anthropic's customer story on the company, Claude helped Gamma lower its costs while increasing user satisfaction by 30% and free-to-paid conversions by 20%. A free-to-paid conversion is a user moving from using the product for free to paying for it. The model that Gamma tested against its existing solution, before shipping the new version of its app, was Claude 3 Haiku.